**Two short-lived tokens, neither renewed by application code**

A Kubernetes pod calling the Claude API through Workload Identity Federation deals with two credentials that expire: the JWT that the cluster projects into the pod, and the Anthropic access token obtained in exchange for it. Kubernetes rotates the first by writing a fresh JWT to the mount path. The Anthropic SDK renews the second by itself, provided the federation environment variables are set in the pod. Every exchange starts with a new read of the mounted file, whose path the SDK takes from `ANTHROPIC_IDENTITY_TOKEN_FILE`.